quote-build, the quoting skill in the Claude for Manufacturing plugin, calls the case with no drawing and only text specs path A. On path A it produces a ROM and never a firm quote. The internal cost-basis sheet is marked ROM, while the customer document presents a budgetary estimate and says nothing about method. An override does not make it firm. The skill points to *Path A* in `reference/hours-ladder.md` for the details.